The Zoom plugin's Android Video SDK design guidance includes a rule about tokens: "Keep token creation strictly backend-side." The accompanying architecture follows the rule, since the app's Session ViewModel / Controller calls a Token API, and behind that API a server-side JWT signer uses the Video SDK app credentials. The guidance belongs to the Video SDK skill of the partner-built Zoom plugin in Anthropic's knowledge-work-plugins GitHub repository.